What triggers activity recording for an organization, and what starts transcript capture for sessions on users' machines? A single step does both, with one condition. The capture of those transcripts, for what are called local sessions, applies to Claude Enterprise organizations, while activity recording is not limited to them. The step in question is enabling the Compliance API.